**Giving sandboxed Bash commands a stand-in session token**

An operator of the Claude Code self-hosted runner can have commands in the Bash sandbox receive a substitute in place of the real session token. This option first appeared in version 2.1.353 (December 18, 2026), and Windows was excluded. The runner flag that turns it on is `--hide-token-from-sandbox`:

```
--hide-token-from-sandbox
```